Say Claude's response asks for three tools at once. A Claude Enterprise organization's AI security server, the HTTPS service that issues allow or deny verdicts, is consulted while none of the three has run yet, and the one verdict that it returns applies to all three together. Inference hooks call this the `tool_call` event. It fires only in organizations that have turned on **Validate tool calls**, with **Check prompts and tool calls** also on.